`./scripts/gh.sh` is the script through which the dedupe command in the anthropics/claude-code repository has Claude interact with GitHub. The command file, `.claude/commands/dedupe.md`, gives four example calls:

```
./scripts/gh.sh issue view 123
./scripts/gh.sh issue view 123 --comments
./scripts/gh.sh issue list --state open --limit 20
./scripts/gh.sh search issues "query" --limit 10
```

In order, they view an issue, view an issue with its comments, list issues, and search for issues.